**Questions and answers about the Dx Winforms plugin**

*Who publishes Dx Winforms, and where is it listed?*
DevExpress makes it. It appears in the Claude marketplace in the Engineering and Code categories.

*What does its Verified label mean?*
Verified is a developer tier. Plugins with this tier come from developers whose identity Anthropic has verified.

*What is Dxdocs?*
Dxdocs is one of the items included in Dx Winforms, listed beside the skills. It connects to api.devexpress.com.

*Which parts of DevExpress WinForms do the skills reach?*
Data-oriented areas include the Data Grid, Tree List, Pivot Grid, Property Grid, Charts and Data Editors. Navigation and form structure are represented by Layout Management, Ribbon and Bars, Accordion and Tab Control. The remaining areas are the Scheduler, AI Chat, Loading Indicators and the MVVM Framework.

*What does the layout area include in practice?*
The skill named devexpress-winforms-layout addresses form layout and docking controls. For LayoutControl it covers the free, flow and table layout modes, as well as groups, tabbed groups, size constraints and runtime customization.

*Does the AI Chat skill name the AI providers it covers?*
Yes. The devexpress-winforms-ai-chat skill, which concerns the AIChatControl, covers AI client registration for OpenAI, Azure OpenAI and Ollama.